**I'm hunting through the Claude Console for a way to pick my tunnel for a Managed Agents session. Where does it show up?**

Look in the MCP server dropdown while creating a session. Open the Sessions page at `platform.claude.com/sessions`, create a session, and select **Create new agent**, which makes the Model Context Protocol (MCP) server list editable. Under **MCP servers**, click **MCP server** and open the dropdown menu. MCP tunnels (a research preview on Claude Platform) are listed at the top, above the public connector catalog. A tunnel appears there when it belongs to the session's workspace and has at least one active certificate. If yours is missing, check which workspace the session is in and whether the tunnel has an active certificate.